An operations engineer monitors a customer-support bot by recording the HTTP status of each request to Claude. His dashboard shows nothing but 200s, while agents keep reporting streamed answers that broke off in the middle.

The status code cannot reveal an interrupted stream from the Messages API. The API returns a 200 success status as soon as the stream starts, before any text has arrived. If the connection drops halfway through a reply, the status was already sent and still reads as success.

The bot's code has to catch the errors that an interruption raises. In the Anthropic Python SDK, that means placing the `client.messages.stream()` block inside `try` and catching two errors: `anthropic.APIError`, which comes from an error event or a request that fails before streaming starts, and `httpx2.TransportError`, which comes from a dropped connection. SDK versions before 1.0 use `httpx` in place of `httpx2`.